**`anthropics/claude-code-action@v1`**

`anthropics/claude-code-action@v1` is the Claude Code GitHub Action, meant for custom CI jobs that go past review. Typical uses are implementing changes from a comment and running scheduled reports. It runs the agent on PR comments, scheduled jobs, and any GitHub event. A workflow step refers to it like this:

```yaml
- uses: anthropics/claude-code-action@v1
```

While it runs, its steps are visible in the repository's Actions tab, the same as any other GitHub workflow.